**Q: When does Claude Code's diff mod actually read my working tree, and does it read more than the built-in panel did?**

The diff mod, which draws the `/diff` pane, reads the working tree only in a fetch, its pass over the repository's changes. A fetch reads the tree for an open pane after an edit that landed or a shell command that ran, or just before a pane opens.

Two reads have no counterpart in the built-in panel. One is a `git status` at a pane's first fetch, standing in for the change time the built-in uses to date a moved file. The other is the repeated fetching by an open nobody asked for, after its first fetch did not open the pane.